Building evals from real traffic, keeping track of latency and token spend, and working out what happened in a failed or slow request are jobs that one Claude Platform feature supports. That feature is OpenTelemetry tracing, available from the Anthropic SDK and from the Claude API. Its scope takes in Managed Agents sessions and tool uses along with Messages API requests, though which details appear depends on whether SDK tracing, API tracing, or both are set up.